**Q: I want to paste Anthropic's SWE-bench Pro numbers next to the public leaderboard in a slide. What are they, and is that fair?**

Keep them apart. Anthropic ran a subset of SWE-bench Pro, and its scores are not comparable to the public leaderboard. The costs are priced as a customer is billed. The results, by model and effort level:

| Model | Effort | Tasks solved | Cost per solved task |
| --- | --- | --- | --- |
| Claude Sonnet 5.5 | `high` (default) | 87.6% | $0.11 USD |
| Claude Opus 5.5 | `low` | 87.4% | $0.12 USD |
| Claude Opus 5.5 | `medium` (default) | 92.8% | $0.22 USD |
| Claude Fable 5.1 | `high` (default) | 92.3% (a single run) | $1.19 USD |

Use the rows to compare these Claude models with one another, and label the Fable 5.1 figure as one run.